Once an issue is well defined, a team may want to begin coding on it and look over the resulting changes. The Claude Marketplace listing for Linear, the product development system for engineering, product, and design teams, says both can be done in Linear. It presents the capability under the heading "Move from issue to implementation."